While browsing Claude's Connectors Directory, a nonprofit coordinator named Aisha spots a tool that her team already uses. She hesitates before adding it. She mostly works from her phone at events and a browser at the office, and she is unsure whether a listed tool will first require installing the desktop app.

It will not. Something connected from the Connectors Directory is a remote connector, which means that Claude reaches the tool through the web. Remote connectors are available on all Claude surfaces: web, mobile, Cowork, Claude Desktop and Claude Code. Aisha adds the tool from the directory, and once it is connected she can use it on both her phone and her browser with no extra setup. The limit to Claude Desktop and Claude Code applies to desktop extensions, the other connection type, which run locally on a computer.